**Troubleshooting: code execution output disappears after a version upgrade**

*Symptom.* Your application calls the Claude Messages API with the code execution tool, which runs code in an Anthropic sandbox. You changed the tool type from `code_execution_20250522` to `code_execution_20250825`, and your parser now reports that it finds no execution results.

*Likely cause.* The parser is still looking for `code_execution_result`. That response type belongs to the legacy tool. After the upgrade, the API no longer emits the old Python execution blocks and returns different types:

| Activity | Response type in current versions |
| --- | --- |
| Bash commands | `bash_code_execution_result` |
| File operations | `text_editor_code_execution_*_result` |

The new types reflect what the tool can now do. The legacy version was limited to Python, and the current versions work through Bash commands and file operations, each with its own result type.

*What to rule out.* The Python work itself is not the thing to rewrite. Existing Python execution keeps working exactly as it did, so a missing result in your logs points first to the code that reads the response.

*Fix.* Match on the new types. A Bash result arrives inside a `bash_code_execution_tool_result` block, shaped like this:

```json
{
  "type": "bash_code_execution_tool_result",
  "tool_use_id": "srvtoolu_xyz789",
  "content": {
    "type": "bash_code_execution_result",
    "stdout": "   A  B  C\n0  1  2  3\n1  4  5  6",
    "stderr": "",
    "return_code": 0,
    "content": []
  }
}
```

*Afterward.* You make this parser change once. The three current versions, `code_execution_20250825`, `code_execution_20260120` and `code_execution_20260521`, share one response block format, so switching among them later takes only a new `type` string.